**I assumed cloudflared chooses which internal MCP server gets a request in a Claude Platform MCP tunnel, and that it will forward to any IP. Am I off?**

On both points. In MCP tunnels (research preview on Claude Platform), cloudflared carries encrypted traffic between the tunnel edge and the proxy. Routing belongs to the proxy, which is Anthropic's component. It looks at each request's hostname and selects the matching upstream MCP server, meaning an MCP server running in your private network. This works because every upstream is exposed as one subdomain under your tunnel domain, so two servers get two subdomains. The proxy also doesn't accept arbitrary destinations: it validates that upstream IPs fall within an allowed range.